After her team registered its own identity issuer with Anthropic, Leila noticed her log importer crashing on a few records: it tried to read a web address and found nothing there.

Those records come from the Compliance API endpoint `GET /v1/compliance/activities`. Their `actor` is a `federated_actor`, an external identity vouched for by a trusted provider, and `provider.type` is `oidc`, which means a customer-registered OIDC federation issuer is the asserting party. The provider's `issuer` field holds that issuer's URL. It is optional, and it is null when the presented credential failed verification.

```json
{ "type": "federated_actor", "provider": { "type": "oidc", "issuer": null } }
```

Leila changes the importer to accept both a missing and a null `issuer`, and she labels the null case "credential failed verification" so that teammates debugging the issuer setup can find those attempts.